`group_by[]=model` asks Claude's Usage and Cost Analytics API (beta) for one row per model, yet a row can still have `model` set to `null`. Code execution usage is the example: it has no value for `model`. The rule holds for any grouped dimension, since listing it in `group_by[]` doesn't guarantee a value, and rows that lack one report `null` for it. Reports should give these rows their own label.